Someone looking for the detailed rules on connector options will find them in `connector-options.md`, which covers Step 12 of setup. Time settings are in `time-config.md` (group 4), and the bulk drop of plant documents is in `document-intake.md` (group 2). All three files belong to the Claude for Manufacturing plugin's `onboarding` skill, where each interview group carries the same number as its step in `SKILL.md`.